**Q: We're upgrading an agent from Claude Opus 4.7 to Claude Opus 5.6, and I'd love for it to do things inside webpages. Is there a tool for that on the new model?**

Yes. Claude Opus 5.6 supports the browser use tool, which is meant for tasks carried out inside webpages.

For your upgrade path this is an added capability. Browser use support came with models released after Claude Opus 4.7, so it is new to anyone moving from Claude Opus 4.7, 4.6, 4.5 or 4.1. Once your agent runs on `claude-opus-5-6`, the browser use tool is an option for the in-page work you have in mind.